When many agents translate code in loops, their outputs remain untracked files until a batch ends and is committed. The loop agents do not make that commit. The job belongs to the orchestrating session, which commits at the boundary between batches. This division of git duties is part of the process in the Claude Code Migration Kit (GitHub repository anthropics/code-migration-kit-with-claude-code).